A museum kiosk answers visitors' questions through the Claude API, using prompt caching for a long exhibit catalog. Replies start quickly when the gallery is busy, but the first visitor after a lull waits noticeably longer.

Three options address this same gap, the slow first request after a quiet spell. Pre-warming loads the prompt's prefix into the cache before a visitor's request needs it. A longer cache duration, called the TTL, keeps the cached prefix available across longer pauses. Keep-alive requests hold the cache alive through the idle stretch.

None of the three is free: all are billed. The developer should measure how many seconds each option removes from that first visitor's wait and write its cost next to that number. Current cache durations and prices should be looked up before making the comparison. The choice comes down to whether the seconds saved justify the added spend.